The ppt-template-creator skill, part of Anthropic's anthropics/financial-services repository, limits itself to PowerPoint-specific patterns. For three other matters it relies on a separate skill named `skill-creator`. General skill-building best practices are referred there. Step 3 of its workflow uses `skill-creator` to set up the skill structure, and step 7 uses it again to package the finished result into a .skill file.